**Logged a response with `stop_reason: "tool_use"` and no answer text, even though code execution is on. Bug?**

That is the expected pause in programmatic tool calling, the Claude API feature that lets Claude's code in a code execution container call your tools. When the script calls one of them, the response stops and contains:

- `stop_reason: "tool_use"`
- a `container` ID
- a `tool_use` block for the tool that was called, such as `query_database`

The `caller` field on that block identifies the code execution run that made the call. A direct, traditional call is marked `"caller": { "type": "direct" }` instead. Run the tool and send back its result so the code can complete. All of this applies with code execution tool version `code_execution_20260120` or later.